**My understanding is that when Claude for Financial Advisors shows stress-scenario results, it's supposed to flag them as hypothetical every time and not treat them as predictions. Have I got that right?**

Yes. The platform-analytics rules in Anthropic's Claude for Financial Advisors plugin state: "Scenario results are hypothetical shocks, not a forecast." Each result is a shock that the connected platform applied to the holdings it analysed. The rules give Claude two instructions about these results. It must say plainly that they are hypothetical wherever it reports them, and it must never present a scenario as what will happen to the portfolio.